A `system.message` event adds privileged system-level context to a session in Claude Managed Agents (beta). Its reach is not limited to one turn: the appended context applies to the turn it accompanies and to all turns after that. Support depends on the primary model. Where that model does not accept the event, the API rejects it with `model_does_not_support_mid_conversation_system`.